The Claude API's writing-speed note, which tells Claude Opus 5.6 roughly how fast it writes, is added to the system prompt automatically. The model receives it even when a request sends no system prompt at all, and there is no request parameter that disables it. Developers aren't billed for the note's text. The note does, however, count toward the context window and toward any task budget that applies.